**Q: Experienced dev, first RAG build with Claude. What's the best way to split up my documents?**

That depends on your use case. In Retrieval Augmented Generation (RAG), the pieces you split documents into are called chunks, and there are many ways to produce them:

- **Equal portions**, where the text is cut into pieces of the same size.
- **Headers and sections**, where a financial report might give chunks such as Risk Factors or Balance Sheet.
- **Semantic meaning**, where the splits follow what the text is about.

Other strategies exist as well. Each approach has tradeoffs, and you need to evaluate them for your specific application, since the chunks you create are what gets retrieved and placed in the prompt to Claude.